**Will our inventory server work inside Excel?**

Chen built an MCP server that exposes warehouse stock levels, and he wants planners to reach it from Claude in Excel. His company manages Claude for Microsoft 365 from the Enterprise Admin Console, where the server is listed under "Managed MCP servers" on the Connectors page under Desktop 3P.

Being listed isn't sufficient. The add-in uses the server only if every one of these settings matches:

- "Transport" is "Streamable HTTP", or "SSE (legacy)" if the server also accepts Streamable HTTP.
- "URL" and "Headers" contain no placeholder in double braces, such as `{{name}}`.
- "Tool policy" has no rules.
- "Headers helper script" is empty.
- "OAuth" is "None" or "Auto-register (dynamic client registration)".

Chen's URL contains a double-brace placeholder, so the add-in skips the server until the URL no longer has one. The server must also allow CORS.